# Worked example: checking an installed Claude Code binary on Linux

Priya installed Claude Code `2.1.89` with the native installer and wants to confirm that the file on disk is the one Anthropic released. She has already imported the release signing key into `gpg` and confirmed its fingerprint, `31DD DE24 DDFA B679 F42D 7BD2 BAA9 29FF 1A7E CACE`.

Her evidence is the release's `manifest.json`, which records a SHA256 checksum for every platform binary and is signed with an Anthropic GPG key. Version `2.1.89` is the first release with a manifest signature. For anything earlier she would find checksums but no detached signature to verify.

She downloads both files from the release's directory and verifies one against the other:

```bash
REPO=https://downloads.claude.ai/claude-code-releases
VERSION=2.1.89
curl -fsSLO "$REPO/$VERSION/manifest.json"
curl -fsSLO "$REPO/$VERSION/manifest.json.sig"
gpg --with-fingerprint --verify manifest.json.sig manifest.json
```

The output shows a `Good signature` line, the `Primary key fingerprint` matches, and there is no `BAD signature`, so the checksums in the manifest can be trusted.

Next she hashes the binary. For a file named `claude` in the current directory, the Linux command is `sha256sum claude`. An installed native binary lives at `~/.local/share/claude/versions/VERSION`, so she points the command there:

```bash
sha256sum ~/.local/share/claude/versions/2.1.89
```

She compares the hash with the value under `platforms.<platform>.checksum` in `manifest.json` for her platform, and the two agree. A colleague on macOS would use `shasum -a 256` in the same way, and one in Windows PowerShell would run `(Get-FileHash claude.exe -Algorithm SHA256).Hash.ToLower()`.